**I'm new to the Zoom plugin for Claude. What does each step I pass to `executeWithDegradation` have to look like, and how does a later step get data from an earlier one?**

`executeWithDegradation` is a backend pattern from the plugin's authorization-patterns reference that runs a chain of Zoom API calls. Each step is an operation object with four fields: a `name`, a `required` boolean, a `requiredScopes` array, and an async `execute(token, previousResults)` function. When the token permits an operation, the function runs it and records the outcome:

```javascript
const result = await op.execute(accessToken, results);
results.push({ name: op.name, success: true, data: result });
```

The `results` array is passed as the second argument to each `execute` call, so a later step can look up an earlier entry by name and read its `data`, as in `prev.find(r => r.name === 'getMeeting').data`.